**Retiring the old store after a dream**

Once Dreaming has consolidated transcripts into a new memory store and the next session uses it, the earlier Claude Managed Agents store can be retired. Anthropic's "Agents that remember" workshop marks this step as optional. In the Console, open **Memory Stores**, find the store, click its three-dots menu and select Archive. From a terminal, with `$MEM` set to the old store's ID, the `ant` CLI does it through the archive command:

```bash
ant beta:memory-stores archive --memory-store-id "$MEM"
```